In Claude Managed Agents, the computer use tool is not available. The tool, which gives Claude screenshot, mouse and keyboard control of a desktop, is listed under the Messages API on every platform that supports it: the Claude API, Google Cloud (Anthropic managed and Google managed), Microsoft Foundry (hosted on Anthropic and hosted on Azure), Amazon Bedrock, Amazon Bedrock (bedrock-runtime) and Claude Platform on AWS. On a model that supports the toolset, one entry in the request's `tools` declares it, and the application runs every call:

```json
{"type": "computer_toolset_20260801"}
```